**Timeline of a Session with the fsi-strip-profile Skill**

The fsi-strip-profile skill in the investment-banking plugin of anthropics/financial-services organizes the creation of a company profile into three steps: clarify requirements, research and plan, and create slides one at a time.

**Opening questions.** Claude is directed to ask whether the user wants one slide or a multi-slide profile of 3-4 slides, and which focus areas or topics to emphasize. No research happens until the user has confirmed.

**Research.** The primary data sources are company filings (BamSEC, and SEC EDGAR's "Item 1. Business" and MD&A), investor presentations and the corporate website. News coverage comes from press releases issued in the last 90 days, M&A activity and changes to guidance.

**Outline and style check.** Before anything is built, Claude prints an outline to chat with 4-5 bullet points per item, using actual numbers and no placeholders. It also prints its style choices: fonts, colors as hex codes, and a chart type for each data set. It then asks, "Does this outline and visual strategy align with your vision?"

**Brand research.** The company's real brand colors must be looked up through web search before slides are created, and guessing them is ruled out. Brand guidelines apply if they are provided. Titles use title case, aligned left and not in ALL CAPS, and fonts match across the deck, including in tables.

**Rendering.** Once a slide exists, converting it to an image for visual review is mandatory. The command `soffice --headless --convert-to pdf presentation.pptx` produces a PDF, and `pdftoppm -jpeg -r 150 -f 1 -l 1 presentation.pdf slide` produces the image.